Users of an assistant built on Claude Fable 5.1 often pause for 10 or 15 minutes. Should the developer pay the 2x cache write for the 1-hour TTL (time-to-live)? Usually not. On Claude Fable 5.1, Claude Fable 5.2, Claude Mythos 5.1 and Claude Mythos 5.2, gaps between 5 and 60 minutes generally cost less to cover by staying on the default 5-minute TTL and refreshing the entry during idle time, unless pauses regularly come close to an hour. The refreshing request is called a keep-alive.